Remove Workspace From Service Account is the Claude API endpoint that removes one workspace from a service account. It uses the `DELETE` method and takes two path parameters: `service_account_id` for the service account and `workspace_id` for the workspace being removed.

```
DELETE /v1/organizations/service_accounts/{service_account_id}/workspaces/{workspace_id}
```

Calling it requires an OAuth access token with the `org:admin` scope. Admin API keys are not accepted.